**Q: My backend is Express. How do I get it to send the cross-origin headers that an embedded Zoom SDK needs?**

Use middleware. For Node.js/Express, the Web SDK Embedding guide in the Zoom plugin for Claude, a partner-built plugin in Anthropic's knowledge-work-plugins repository, sets the Cross-Origin-Opener-Policy (COOP) and Cross-Origin-Embedder-Policy (COEP) headers like this:

```javascript
app.use((req, res, next) => {
  res.setHeader('Cross-Origin-Opener-Policy', 'same-origin');
  res.setHeader('Cross-Origin-Embedder-Policy', 'require-corp');
  next();
});
```

The function registered with `app.use` calls `res.setHeader` once for each header and then calls `next()`. These are the two headers that the guide requires for cross-origin embedding with SharedArrayBuffer, which it says Zoom's web SDKs need for 720p sending, virtual backgrounds and gallery view.